**Q: Checking my notes: both classic Zoom Phone recording write scopes list the same three APIs, and only the audience changes. Do I have that right?**

A: You do. In the Zoom plugin's classic OAuth scopes reference (`partner-built/zoom-plugin` in `anthropics/knowledge-work-plugins`), `phone_recording:write` and `phone_recording:write:admin` are each associated with Delete a call recording, Update Auto Delete Field and Update Recording Status. The first is described as "View and manage your call recording information," covering the user's own call recordings. The second is described as "View and manage all users' call recording information." Neither list includes Download a phone recording, which appears under `phone_recording:read`, `phone_recording:read:admin` and `phone_recording:master`.